**Inference hooks: where do I see the verdict timeout and how much traffic gets checked?**

Both numbers are in the `inference_hooks_configuration` setting, returned by the Compliance API's effective organization settings endpoint, `GET /v1/compliance/organizations/{organization_id}/settings`. Inference hooks inspect prompts by asking the organization's endpoint for a verdict.

`prompt_verdict_timeout_ms` gives the maximum time spent waiting for a verdict on a prompt, expressed in milliseconds. `rollout_percentage` gives the share of requests that get inspected, as a number between 0 and 100. Expect the setting only while `inference_hooks_enabled` is true and an endpoint has been saved. When it is missing from the response, no prompt is being inspected.